**Caching a long system prompt for a whole thread**

An agent with a lengthy system prompt and many tool definitions can mark them for caching once and benefit on all following turns. The same is true of a marked message block, provided it isn't the last block of that first request. Choose the positions with care: later turns send only new messages, so nothing marked earlier can be unmarked or repositioned. These lasting markers are the `cache_control` breakpoints of the create request, the first request of a Claude API message thread (beta header `message-threads-2026-08-12`).